At Hana's office, all web traffic passes through a company proxy that inspects encrypted connections, and the proxy's root certificate exists only in the Windows certificate store. Git clones work on her desktop but not in the sandbox that her team's tool starts.

Anthropic Sandbox Runtime (srt), in its alpha Windows support, steers Git for Windows to the OpenSSL backend (`http.sslBackend=openssl`). On that backend git reads a PEM bundle, a file of certificates, and not the Windows certificate store, so a root that lives only in the store is invisible to it.

The fix applies to a host, meaning the program that runs the sandbox, that does not terminate TLS itself and whose network path needs such a root. That host must set the environment variable `GIT_SSL_CAINFO` to a PEM bundle that contains the root.